`speed`, `inference_geo` and `stop_reason: "refusal"` point to Claude API costs that token counts alone do not reveal. The first two are examples of request parameters billed at a premium over the standard rate, and the rates are listed on Anthropic's Pricing page. The third marks a response that ended in a refusal, and some of those responses are billed. When refusals make up a meaningful share of responses, a cost profile sizes them as a separate line item.